**Keeping prompts and denials for an allowed connector tool**

Exempting a connector tool from Auto mode's safety classifier in Claude Desktop on 3P doesn't have to remove the other controls on it. Rules under `permissions.deny` and `permissions.ask` remain in force for a tool that `permissions.allow` also names. For a tool whose `toolPolicy` in `managedMcpServers` is `"ask"`, continued prompting relies on one line in the same Claude Code managed settings file, the `parentSettingsBehavior` key with the value `"merge"`:

```json
{
  "parentSettingsBehavior": "merge",
  "permissions": {
    "allow": ["mcp__tickets__create_ticket"]
  }
}
```